The directory `shared/evals/report`, under the claude-api skill's base directory, holds the Node report builders for the `/claude-api build-eval` workflow. The base directory is the "Base directory for this skill" shown when the skill loads. The builder takes the flow directory `.claude/hillclimb/<flow>/` as its argument. This snippet selects the full viewer, `build-report.mjs`, when that file exists, and otherwise selects `build-report-lite.mjs`:

```bash
R="<base directory>/shared/evals/report"
B="$R/build-report.mjs"; [ -f "$B" ] || B="$R/build-report-lite.mjs"
node "$B" .claude/hillclimb/<flow>/
```